An engineer whose company uses one cloud platform's client in the Anthropic SDK for PHP sends a fix for a service file there. She never works with the other platform and didn't look at its code.

REVIEW.md in anthropics/anthropic-sdk-php pairs two directories. A file in `src/Foundry/Services/` has a `Mantle` counterpart in `src/Bedrock/Services/`. A change to the Foundry file that its Mantle counterpart does not get is reported as Important, and so is the reverse: a change to the Mantle file that the Foundry file does not get. The single exception is when the platforms differ on that point. So she should open the counterpart file and apply the same change, unless her fix concerns something on which the two platforms really differ.